**Q: To save time I want to flip effort levels partway through one long Claude conversation and log the cost of each stretch. Is that a fair comparison?**

No. Keep effort fixed within any session whose cost you are measuring. On the Messages API the top-level effort shapes the rendered prompt, so changing it mid-conversation can invalidate all or part of the prompt cache. A raw-API probe on a current top-tier model re-billed the full prefix on 3 of 3 effort switches and on none of 9 same-effort continuations. If you switch mid-session, that cache invalidation noise lands in the effort arm's cost numbers and looks like a property of the effort level. Run a separate session for each effort setting and compare those.